**Reading Anthropic's prompt caching results: questions and answers**

*What did Anthropic claim overall?* In announcing prompt caching, a feature that caches frequently used context between API calls to Claude, Anthropic said that costs for long prompts could fall by up to 90% and latency by up to 85%, while customers supplied Claude with more background knowledge and example outputs.

*How was latency measured in the examples?* Each use case reported time to first token, the wait before the response begins, with and without caching.

*Which case saved the most?* Chatting with a book through a 100,000-token cached prompt showed the largest reductions. Time to first token went from 11.5s to 2.4s, a 79% drop, and cost fell by 90%.

*What happened with many-shot prompting?* Many-shot prompting places many examples in the prompt. With a 10,000-token prompt, time to first token moved from 1.6s to 1.1s (-31%) and cost dropped by 86%.

*And with conversation?* A 10-turn conversation with a long system prompt went from about 10s to about 2.5s (-75%). Its cost reduction, 53%, was the smallest of the three.

*Why cache many examples at all?* Anthropic counts detailed instruction sets, meaning extensive lists of instructions, procedures and examples, among the uses for caching. It observes that developers often put only a few examples in a prompt, and says that caching lets them reach better performance by including dozens of diverse examples of high-quality outputs.